A team lead has finished all six acts and is asked what it would take to extend the demo for his firm. Anthropic's Research Desk workshop, sample code for Claude Managed Agents that is not maintained, closes with four suggested directions.

For richer grading, he can use outcomes (declared goals that a grader checks against a rubric) with file-based rubrics, such as grading the memo against a checklist the PM maintains. To widen what the head of research agent can reach, he can give it more tools, or MCP servers with vault credentials for internal data. Self-hosted environments apply if filings analysis must run inside one's own network. For production-grade dispatch handling, webhooks can replace the in-process watcher that answers the head's tool calls.

The workshop also links to "Scaling Managed Agents" for the architecture story.